**The recovery path after a context-length error**

A request is too long, so the error handler drops old messages and resends. That branch may rarely run, but it rewrites sent history just as client-side summaries, media caps, rolling windows, last-N retention and trimmed tool results do. On Claude API models with preserved thinking, such as Sonnet 5.5 and later, reasoning after the edit point is lost or the request fails. The API's own threshold compaction and context editing never count as edits. An audit files these client paths under history management and asks one question to select the fix: do verbatim turns follow the summary?